Lucia runs one receiving endpoint for two subscriptions that both match pushes to the same repository: one starts a review agent, and the other updates release notes. Her hand-written MCP server labels each HTTP delivery with the push's own ID, and the release notes never update.

The MCP Events extension (SEP-3415, created 2026-10-05) keeps two identifiers apart for this case. `webhook-id` is transport-level: it identifies one delivered message and lets receivers discard retries, as Standard Webhooks intends. `eventId` is application-level and identifies the upstream event.

One upstream event can match several subscriptions that deliver to the same receiver. With `eventId` reused as `webhook-id`, a receiver deduplicating on `webhook-id` accepts the first delivery and silently drops the others, which is Lucia's symptom. Her server should generate `webhook-id` itself for each delivered message and leave the push's identifier in `eventId`.